**In the Claude Academy course on Claude with Google Cloud's Vertex AI, the meal plan prompt starts with "What should this person eat?" What's wrong with that, and what replaces it?**

That opening is the course's example of a weak prompt. It is a question rather than an instruction, and it doesn't define what Claude should produce. The course rewrites it to be clear and direct:

```
Generate a one-day meal plan for an athlete that meets their dietary restrictions.
```

"Clear" here means simple language that states exactly what is wanted, and "direct" means an instruction that starts with an action verb. The new line begins with "Generate" and spells out the task in a single sentence.